A school-timetable builder sells for a flat yearly fee, so its developer watches spending closely. He wants the inexpensive model to get planning help from a premium one, but only if he can rein in that help, and he hasn't yet chosen which API to build on.

That condition points to the Messages API. Two APIs support an advisor, a higher-intelligence model that the executor model consults mid-generation, and both are in beta. On the Messages API, he adds a tool of type `advisor_20260301` to the request's `tools`, names the advisor in the tool's `model` field, and sends the beta header `advisor-tool-2026-03-01`. This tool takes `max_uses`, `max_tokens` and caching options.

Claude Managed Agents, the other route, enables its advisor through the agent's `multiagent` block and offers none of those three controls.